**Does the SDK reject odd URL schemes before they reach my driver?**

*Surely something like `data:` or `view-source:` gets filtered out upstream? I'm using the beta browser toolset with Claude.*

It doesn't. The browser toolset in Anthropic's Python and TypeScript SDKs doesn't check a URL's scheme. Your driver, the code that operates the browser, must refuse every scheme that you don't intend it to open. Examples include `javascript:`, `view-source:`, `data:`, and `file:`.

Most drivers need only `http` and `https`. Anthropic's example URL policy, the function that approves or refuses `navigate` URLs, follows that approach: it permits only `http` and `https` URLs, plus `about:blank`.